**Where `ultrathink` raises a turn to `xhigh`**

`ultrathink`, Claude Code's keyword for deeper reasoning on one turn, can also lift that turn to `xhigh` effort when typed in one of three places:

- the terminal prompt, on Claude Code v2.1.311 or later
- VS Code's chat box, on v2.1.316 or later
- a local session in the desktop app's Code tab, on v2.1.316 or later

The terminal displays the word in rainbow colors when it can raise the turn, and VS Code shows it in rainbow colors too.